Wei's company has two lines of business on Claude. It sells a note-taking product to individuals, with the API working out of sight, and it also resells raw inference to other companies. When registering customers, Wei has to say which arrangement each one falls under.

The User Profiles API on the Claude platform expresses this with `UserProfileAccessType`, which describes how the platform uses the API on behalf of the entity that a profile represents.

```
UserProfileAccessType = "application" or "passthrough"
```

With `application`, the platform sells a product that uses the API behind the scenes, and the profile represents an individual end-user of that product. That fits a person using the note-taking product. With `passthrough`, the platform resells raw inference, and the profile identifies the resold-to company. That fits each company that buys inference from Wei's firm.